**Q: I've run plenty of CI pipelines. My MCP Registry workflow hits "invalid audience", so I plan to download `mcp-publisher` from `releases/latest` and be done with it. Reasonable?**

Upgrading is the right idea, but not that way. The fix for "invalid audience" when publishing to the MCP Registry (in preview) from GitHub Actions has two steps: update `MCP_PUBLISHER_VERSION` to a compatible release, then rerun the workflow. The error appears because your `mcp-publisher` binary is too old for the registry deployment.

The variable is set in the job's `env` block:

```yaml
env:
  MCP_PUBLISHER_VERSION: v1.8.1
```

Replace the value deliberately with the release tag you intend to use. Do not switch to the `releases/latest` URL, which is mutable. The example workflows pin a specific release and verify its Sigstore bundle before extracting the binary.